Sofia, a localization lead, starts a Claude Code job meant to check 40 translation files with one agent per file. Only some begin right away. On her older laptop even fewer start than on a colleague's desktop, and she suspects the job has hung.

What she sees matches the default behavior of a Claude Code workflow, a run that launches agents through `agent()` calls. A run executes up to 16 agents at once, and fewer when Claude Code has fewer CPUs available, which can account for the gap between the two machines. The remaining `agent()` calls are queued and wait for a free slot.

If Sofia wants a different number, Claude Code v2.1.269 or later reads the environment variable `CLAUDE_CODE_WORKFLOW_MAX_CONCURRENT_AGENTS`, which accepts plain digits from `1` to `256`. Higher values raise memory use, because each running agent's transcript stays in Claude Code's memory.